Anthropic's case study of Pacific Community Ventures (PCV), a community lender, notes that workers tell an anonymous survey things they would never say to their boss. PCV gathers such responses through worker voice surveys run with AIKKA, its Claude-powered survey tool. It removes the names and then passes the responses back to the small business owners it serves.